The proxy is Anthropic's routing component in the tunnel stack for MCP tunnels on Claude Platform, a research preview. Running inside your network, it has three jobs. It terminates inner TLS, the encryption from Anthropic's back end to the proxy. It validates that upstream IPs fall within an allowed range. It routes each request to the correct upstream Model Context Protocol (MCP) server based on hostname.